`client.messages.create` in the Anthropic Python SDK accepts a `system` string, and a language rule in that string sets the language of the reply. This call tells Claude Opus 5.6 to answer in French even though the question arrives in English:

```python
client = anthropic.Anthropic()

message = client.messages.create(
    model="claude-opus-5-6",
    max_tokens=1024,
    system="Always respond in French, regardless of the language the user writes in.",
    messages=[{"role": "user", "content": "How do I reset my password?"}],
)

print(message.content)
```

The first line creates the client, `messages` holds the user's turn, and the last line prints the content of the response.